The backstop for a hung wrapped MCP tool call differs by SDK on self-hosted workers in Claude Managed Agents (beta). It is the fallback that turns the hung call into an error tool result when the worker's MCP client has no timeout. Python and Go both rely on the worker's tool call limit, which fires after 325 seconds. TypeScript relies on the MCP SDK's default request timeout, which fires much sooner, after about a minute.